Sam typed `claude --model data-claude-opus-4-8` and the session failed with `is not in your role's availableModels allowlist`. What confuses him is that the message names a model he never asked for.

Sam's company uses Claude apps gateway on AWS with per-team model ids backed by Bedrock application inference profiles, and he belongs to both `team-platform` and `team-data`. The gateway by default applies the first matching policy in `gateway.yaml`, which for him is `team-platform`, whose `availableModels` list omits the data team's id. In this situation the error names Claude Code's default model rather than the id that was typed, so the model shown in the message does not reveal the real cause.

His administrator resolves it by adding Sam to a pair group such as `team-platform-and-data` and listing a policy for it, allowing both teams' ids, above the single-team policies.